`permission_policy: { type: "auto" }` on a Claude Managed Agents toolset allows a tool call to pause until it is approved or refused. The answer comes from the application, in the loop that reads the session's event stream. Two rules govern that answer. When nobody is watching the run, reply `deny`. And never write the loop so that it replies `allow` to every paused call. In TypeScript the policy appears in the toolset's defaults:

```typescript
default_config: { enabled: true, permission_policy: { type: "auto" } }
```